Mei-Ling builds the front end for a tutoring platform and has to sketch a detail card for one skill before the backend is wired up. She wants to know what data comes back so she can lay out labels.

The Claude API's Get Skill endpoint, `GET /v1/skills/{skill_id}`, responds on success with HTTP 200 and a JSON Skill object. Its example contains seven fields: `id`, `created_at`, `display_name`, `latest_version_id`, `source`, `type` and `updated_at`.

```json
{
  "id": "skill_01JAbcdefghijklmnopqrstuvw",
  "created_at": "2024-10-30T23:58:27.427722Z",
  "display_name": "display_name",
  "latest_version_id": "latest_version_id",
  "source": {
    "type": "custom"
  },
  "type": "skill",
  "updated_at": "2024-10-30T23:58:27.427722Z"
}
```

Six of the values are strings in this example, while `source` is a nested object. Mei-Ling can use it as placeholder data for the card.